A logistics developer's agent kicks off two slow route calculations and then signals that it is pausing. His loop sits idle, expecting the server to resume by itself, and nothing happens.

The pause is a `wait` call, from the Claude Messages API wait tool (`wait_20261101`), and the API does not wait on his behalf. His code has to send the next request when one of these happens:

- A result is ready.
- Any `timeout_seconds` in the `wait` call's input has passed.
- His own `max_wait_seconds`, set on the tool definition, has passed.

That request answers the `wait` call with a `tool_result` of its own. It also sends each ready result as a separate `tool_result` carrying the `tool_use_id` of the call it belongs to. If only the first route is done, he sends two `tool_result` blocks: one for the `wait` call and one with the first route call's `tool_use_id`.